**Saw `"type": "unavailable"` in a Claude response's `cache_miss_reason`. Did part of my call fail, and can I trust the answer I got?**

Your request was processed normally. Cache diagnostics on the Messages API is best-effort and never blocks or fails a request. `unavailable` refers only to the diagnostic information, which couldn't be provided this time.

One cause is the comparison horizon: in a very long conversation whose only change lies deep in the message list, you might get `unavailable` rather than a precise location. Another is a difference in a prompt-affecting parameter such as `tool_choice`, `thinking` or `output_config` while `model`, `system` and `tools` match. Keep those parameters constant for the lifetime of a cached conversation, and fall back on manual prompt caching checks if the result persists.